The build container for a documentation site is kept deliberately small, and its owner does not want to add another package. Yet a step that asks Claude to write page descriptions returns a whole JSON object, and he needs only one piece of it. His first thought is to install `jq`, the JSON-filtering utility, and pipe the response through it.

If the step calls the Claude API with `ant`, Anthropic's CLI, that extra install is unnecessary. The CLI provides output formatting and response filtering of its own. Its `--transform` option takes a query and extracts fields from the API response, which does the job that a separate tool such as `jq` does for `curl` users. A Messages API call through `ant messages create` returns the full response object, with fields such as `content`, `stop_reason` and `usage`, and adding a `--transform` query is how he pulls out the field he wants.